**Q: Tearing down a Docker Compose MCP tunnel for Claude Platform, though we may rebuild it later. Do I need to wipe the entire project folder to get rid of the secrets?**

You don't. In a Compose deployment of MCP tunnels on Claude Platform (research preview), private keys and certificates live in `data/`. The tunnel token's location depends on your setup: `data/tunnel-token` in the programmatic flow, or your shell environment in the manual flow.

After stopping the stack and archiving the tunnel, remove the stored files:

```bash
sudo rm -rf data
```

The `config/` directory and `docker-compose.yaml` contain no secrets. Since you may re-provision, keep them. If you decide against rebuilding, you can remove those as well.